Rosa runs a small bakery and asked Claude to "write something for the shop." The reply was pleasant but generic, and she couldn't use a word of it on her chalkboard. She assumed the tool just wasn't suited to small businesses.

The fix is in the prompt. Claude works best when it receives clear and specific instructions, so an unhelpful answer is a sign to sharpen the request. Rosa can rewrite hers like this: "Write three two-line chalkboard messages announcing that sourdough is half price on Tuesday mornings. Keep the tone warm and playful, and avoid exclamation marks." The new version names the format, the quantity, the subject and the tone. Each of those details is a specific instruction that the first prompt left out, and specific instructions are what Claude handles best.